Must a Claude Managed Agents agent stop and wait while a large multi-agent program executes? It doesn't have to, because the server does that execution in the background. The session's agent is free to continue with other work or to finish its turn, and it can look in on progress. More than one such execution can be open in a session simultaneously. Each is called a workflow run, a beta capability.